**`GET /v1/organizations/academy/enrollments` called without parameters**

`GET /v1/organizations/academy/enrollments` in the Admin API needs no parameters. Called bare, it returns pages of 20 Claude Academy enrollments, sorted by `created_at` (when the member first enrolled) in descending order. Three optional parameters change this: `limit` takes 1 to 1,000, `order_by` takes `created_at` or `updated_at`, and `order` takes `desc` or `asc`. These two requests are therefore equivalent:

```
GET /v1/organizations/academy/enrollments
GET /v1/organizations/academy/enrollments?order_by=created_at&order=desc&limit=20
```